**When no display choice is made for Claude's reasoning**

A Claude API request that uses reasoning, on a supported model such as `claude-sonnet-5-6`, does not have to choose how that reasoning is shown, because defaults exist for it. The same request is also subject to certain limits that come with reasoning being in use. These display defaults and limits are part of the thinking configuration for the stable thinking feature. Cost cannot be reduced through visibility: every `display` value produces an identical bill, as thinking tokens are charged as output tokens whether shown or hidden.